A person who followed a design link in Claude Desktop after the 2026-12-24 update landed on the Design page inside Claude's main window, or in the browser, and no standalone window appeared. That was the intended result of v20.3155.1, the release that removed the separate Claude Design window and sent links to Claude Design to those two places.